Protected health information (PHI) must stay out of any Claude workspace with 30-day retention when a company's Business Associate Agreement (BAA) covers PHI only under zero data retention (ZDR). That raises the question of how to use PHI with a model that requires 30-day retention. The route to ask the Anthropic account team about is a separate HIPAA-ready organization, and PHI is held back until the team confirms its readiness.